**Briefing: the SAP Fiori MCP Server plugin**

The SAP Fiori MCP Server is one of the plugins in the Claude plugin marketplace, where its page sits at claude.com/marketplace/plugins/sap-fiori-mcp-server. The marketplace listing introduces it in two sentences: "MCP server for SAP Fiori development tools for Claude Code. Build and modify SAP Fiori applications with AI assistance."

*What kind of thing it is.* The plugin takes the form of an MCP server. MCP stands for Model Context Protocol, and an MCP server is a program that makes a set of tools available to an AI application. In this case the tools are SAP Fiori development tools, and the application named as receiving them is Claude Code.

*What it is for.* According to the listing, the plugin supports two kinds of work on SAP Fiori applications. One is building them, and the other is modifying them. Both are described as being done with AI assistance.

*What else the listing shows.* Beside the description, the marketplace page gives an install count, which stood at 652 when the page was recorded. It also has a "Plugin source" entry with a link labelled "View source".